**Design note: organization control-plane actions and CloudTrail**

On Claude Platform on AWS, CloudTrail sorts each `aws-external-anthropic` IAM action into one of two types. Data events are high-volume data-plane operations, and Management events are control-plane operations. An administration tool that works with the four areas below calls only Management actions.

**Workspaces.** Under `/v1/organizations/workspaces`, `POST` needs `CreateWorkspace` and `GET` needs `ListWorkspaces`. For a single workspace, `GET /{id}` needs `GetWorkspace`, `POST /{id}` needs `UpdateWorkspace`, and `POST /{id}/archive` needs `ArchiveWorkspace`.

**External keys.** The collection `/v1/organizations/external_keys` takes `RegisterKey` for `POST` and `ListKeys` for `GET`. A single key takes `GetKey` for `GET /{id}`, `UpdateKey` for `POST /{id}` and `DisableKey` for `DELETE /{id}`. The tool's policy should name `RegisterKey` and `DisableKey` explicitly, because `Create*` and `Delete*` patterns miss these verbs.

**Telemetry destinations.** A destination can export telemetry from every workspace in the organization, in every region. Under `/v1/organizations/telemetry_destinations`, `CreateAccountTelemetryDestination` authorizes `POST` and `ListAccountTelemetryDestinations` authorizes `GET`. On `/{id}`, `GET`, `POST` and `DELETE` map to `GetAccountTelemetryDestination`, `UpdateAccountTelemetryDestination` and `DeleteAccountTelemetryDestination`. `POST /{id}/test` maps to `TestAccountTelemetryDestination`. These six are account-scoped, so their statement uses `Resource: "*"`; a workspace ARN has no effect on them.

**Compliance.** Reading `GET /v1/compliance/activities` requires `ListComplianceActivities`. Answering a review case through `POST /v1/compliance/review/cases/{id}/respond` requires `RespondToAccountComplianceReviewCase`. Every compliance action is a Management event.

The HTTP method does not decide the type. `GET /v1/organizations/workspaces` is a read and counts as Management, while `POST /v1/messages` counts as Data.